**Should `scope_id` on the files endpoint be my agent's ID? I want everything tied to one run in Claude Managed Agents.**

Pass the session ID instead. On `GET https://api.anthropic.com/v1/files`, the `scope_id` query parameter takes the ID of a Claude Managed Agents session (the kind that looks like `sesn_abc123`), and the response lists the files associated with that session. Send the Managed Agents beta header along with your key and version:

```bash
curl "https://api.anthropic.com/v1/files?scope_id=$SESSION_ID" \
  -H "x-api-key: $ANTHROPIC_API_KEY" \
  -H "anthropic-version: 2026-10-21" \
  -H "anthropic-beta: managed-agents-2026-04-01"
```

This is how you find what the agent wrote to `/mnt/session/outputs/` during the session. Each file can then be downloaded from `/v1/files/$FILE_ID/content`.